**Deciding how closely to guide Claude Code**

A developer can stay involved and guide Claude Code directly, or let the work proceed autonomously. The first approach is called hands-on steering, while the autonomous options are goal and loop runs. For instruction on choosing between them, Claude Academy offers Claude Code in Action, its course on long sessions that need less supervision.